**Q: Can Claude Science make something clickable out of my results, rather than another static figure?**

It can. Ask Claude for an interactive page with viewers for your results, such as protein structures, molecules or tables. Describe what the page should show and what you want to be able to do on it. For a structure, the request could be: "Make a page that shows this structure and lets me click each binding site." If you're on a Team or Enterprise plan, interactive viewers need **Artifacts** turned on, and an Owner can check that under **Organization settings > Artifacts**.